**Q: I build on Together AI and use Claude a fair amount. Is there anything in the Claude marketplace made for that platform?**

Yes. The Claude marketplace lists a plugin named Together AI Skills, at claude.com/marketplace/plugins/togetherai-skills. It provides Agent Skills for the Together AI platform, and its listing names eight areas that those skills span: inference, training, embeddings, audio, video, images, function calling, and infrastructure. The plugin is therefore not limited to text generation. It reaches from running and training models, through media such as audio, video and images, to function calling and the infrastructure side of Together AI.